Suppose that requests which shouldn't get zero data retention (ZDR) already run in a Google Cloud project linked to your company, and you use Claude Models on Google Cloud (Google managed). If you haven't yet accepted the Platform Zero Data Retention terms, a new project isn't the only option. Your Anthropic account team can be asked to keep ZDR off the existing linked project. In exchange, the entire project must satisfy its models' 30-day retention requirement, and acceptance of the terms has to wait until the team confirms.